Kwame, an IT architect, is choosing between Claude.ai sign-in and his company's own gateway for the Office add-in. He wants to trace what happened when a workbook changes unexpectedly, and worries that one option leaves gaps.

Office agents can send spans, the timed records of each turn, to a custom OpenTelemetry collector. This is available to Claude Enterprise organizations and to direct provider deployments (Amazon Bedrock, Google Vertex AI, or a gateway). Reconstructing a session yields a complete, ordered transcript of the interaction in both modes.

Finding the user differs. Claude.ai deployments filter by `user.email` (or `user.account_uuid`) and `session.id`. Direct provider deployments filter by `session.id` and correlate with identity provider logs. Both then order `agent.query` spans by timestamp and read `user.message`, `tool.input`, `tool.output`, and `tool.accept_decision`. Kwame should note that assistant response text isn't included in the emitted span data.